**Somebody on my team claims that agents can't use fast mode on Google Cloud at all. True for the Anthropic managed platform?**

That's mistaken. Claude Models on Google Cloud (Anthropic managed) makes fast mode, the premium-priced setting for up to 2.5x higher output tokens per second, available through both APIs:

- **Managed Agents:** Claude Opus 5.6 and Claude Opus 5.5. Set `speed: "fast"` on the agent's model object.
- **Messages API:** Claude Fable 5.2, Claude Mythos 5.2, Claude Opus 5.6 and Claude Opus 5.5. Set `speed: "fast"` on the request.

The agent list is the shorter one, since Claude Fable 5.2 and Claude Mythos 5.2 appear only under the Messages API. Your teammate may be thinking of Claude Models on Google Cloud (Google managed), where fast mode is listed only for the Messages API.